Analysts, traders, compliance officers, and operators who already work with Kpler day-to-day are the intended audience of one plugin in the Claude marketplace. It was built so that these existing Kpler users can have Claude read Kpler's maritime and commodities intelligence for them, with no ability to alter the data. That plugin is the Kpler MCP connector.